Neither a passing check nor a failing one prevents a person from putting a statement on record about an automatic control in claude.ai Security posture. The statement describes the organization's standing on that recommended setting or practice, and most controls accept one. It reflects what the person says, not what a check found. The name for this recorded statement is an attestation.